Nadia, a senior associate, pastes the same four paragraphs about her firm's review standards at the top of every new chat with Claude. With dozens of NDAs crossing her desk each week, she sometimes trims the paragraphs or forgets the list of terms the firm rejects, and the review comments drift.

Projects in Claude remove that repetition by providing persistent context. She uploads the review playbook, the templates and the term lists to a Project one time. From then on, Claude references those documents automatically in every conversation inside that Project, so each new NDA starts with the standards already in place.

This fits high-volume legal work in particular, because reviews at scale need consistency while playbooks tend to sit in shared drives and much of the know-how stays in senior associates' heads.